Inference hooks, which let a Claude Enterprise organization's AI security server allow or deny requests before inference, are deployed for data loss prevention (DLP) more often than for anything else. In that setup the server forwards the transcript to the organization's DLP scanner and denies prompts that carry regulated or classified material. A policy engine is another option: the server enforces the organization's own rules, such as working-hours controls, project-scoped restrictions or model allowlists.